**Working with skill versions in Rust (beta)**

Two paths cover creating, listing, reading and deleting skill versions in the Anthropic Rust SDK's beta client. At `/v1/skills/{skill_id}/versions`, a `POST` adds a version and yields `BetaSkillVersion`, while a `GET` yields `Page<BetaSkillVersion>`. At `/v1/skills/{skill_id}/versions/{version}`, a `GET` yields `BetaSkillVersion` and a `DELETE` yields `BetaDeletedSkillVersion`. In that order, the methods are `create(VersionCreateParams)`, `list(VersionListParams)`, `retrieve(VersionRetrieveParams)` and `delete(VersionDeleteParams)`, all on `client.beta().skills().versions()`.

```rust
// old is a VersionDeleteParams
client.beta().skills().versions().delete(old).await
// returns BetaDeletedSkillVersion
```